An error tracker for a car-sharing support bot shows an occasional HTTP 410 from a Python job that iterates over Claude cost rows. The developer is puzzled, since the Python SDK handles paging, and has added a retry that resends the failed page.

In Claude Platform's beta Usage and Cost Analytics API (`/v1/organizations/analytics/usage` and `/v1/organizations/analytics/cost`), a 410 during paging means the cursor, the marker for the next page, expired when the data refreshed. Automatic paging doesn't prevent this: the status can come from an SDK iterator just as it can from curl with `page=<next_page>`.

Resending the same page reuses the expired cursor. The job should start again from the first page, which means beginning a new iteration. Clearing the rows collected so far keeps the restarted run from counting them twice.